The Component View quick start for the Zoom Meeting SDK for Web creates the client once, not on every render, and then awaits `client.init()` and `client.join()` inside a try/catch. `zoomAppRoot` is the container element, and `debug: true` enables debug logging.

```javascript
import ZoomMtgEmbedded from '@zoom/meetingsdk/embedded';

const client = ZoomMtgEmbedded.createClient();

async function startMeeting() {
  try {
    await client.init({
      zoomAppRoot: document.getElementById('meetingSDKElement'),
      language: 'en-US',
      debug: true,
      patchJsMedia: true,
      leaveOnPageUnload: true,
    });

    await client.join({
      signature: signature,
      sdkKey: SDK_KEY,
      meetingNumber: '1234567890',
      userName: 'User Name',
      password: 'meeting-password',
    });

    console.log('Joined successfully!');
  } catch (error) {
    console.error('Failed to join:', error);
  }
}
```